A transformation lead at an energy company with offices on several continents needs one outside firm that can cover planning, technology work and ongoing operations for a Claude rollout. Size matters to him, so he wants a headcount for each candidate.

Accenture is one firm he would find on the Claude Service partners page, where it is listed in the Global Premier tier. In its entry, Accenture calls itself "a global professional services leader helping enterprises reinvent with AI, cloud, and digital technologies." It gives its workforce as 779,000 people and says it creates value through strategy, consulting, technology and operations worldwide.

Those four service areas line up with the range he is asking for, and the 779,000 figure fills his headcount column. Both are Accenture's own statements about itself, and he should record them that way in his comparison.